Kenji, an IT administrator supporting a legal team, is asked where the lawyers' list of AI systems is actually saved. He looks on a freshly set-up machine and finds nothing. The ai-inventory skill, which belongs to the ai-governance-legal plugin in Anthropic's claude-for-legal repository, keeps its EU AI Act inventory in one YAML file:

```
~/.claude/plugins/config/claude-for-legal/ai-governance-legal/ai-systems.yaml
```

An absent file is normal before any system has been recorded. The skill instructs Claude to create the file, with an empty `systems:` list, when the first `add` runs, so Kenji has nothing to prepare by hand.

Every new system receives an ID of the form `sys-NNN`, where NNN is the next integer in the file. The skill's own sample entries are `sys-001` and `sys-002`. These IDs are what the `edit`, `classify` and `show` arguments take.